**Question:** People keep mentioning "Skills" for Claude. Is a Skill just a saved prompt? And can I use one without turning on any tools?

**Answer:** No on both counts. Agent Skills are organized folders containing instructions, scripts, and resources, so a Skill can hold more than prompt text. Claude loads these folders dynamically to perform specialized tasks, which makes them a way of extending what Claude can do.

They also have a prerequisite: Agent Skills require the code execution tool to be enabled. That tool provides sandboxed code execution, and a setup without it does not meet the requirement for Skills.

Anthropic launched Agent Skills on October 16, 2025, as a beta identified by `skills-2025-10-02`.